**Q: My shell script captures the output of an `ant` command and parses the error JSON when a call fails. Since upgrading, the captured text has no error in it. Why?**

The error moved to a different stream. Version 2.17.0 of Anthropic's `ant` CLI (2026-12-07) began printing API errors on stderr instead of stdout. Scripts that read an error's JSON from stdout need to read it from stderr instead. Shell capture and pipes take stdout by default, so redirect stderr and parse that. With your own command and arguments passed in as `"$@"`:

```bash
ant "$@" > result.txt 2> error.txt
```

On an API error, the JSON is now in `error.txt` instead of `result.txt`.